**Does Claude Mythos 5 have its own system card? I can only find one with Fable in the title.**

You found the right document. Claude Mythos 5 has no separate card, because Anthropic covers it together with Claude Fable 5 in a single system card. That card is the report on safety evaluations and deployment decisions, and it addresses both models.

The pairing follows from how the two relate. Claude Mythos 5 (`claude-mythos-5` on the Claude API) is the same model as Claude Fable 5, with matching specifications and pricing, but only organizations verified through Anthropic's verification programs can use it. If you are researching the safety testing behind either model, or the decisions about how it was deployed, read the joint card.